**"Invalid access token, does not contain scopes."**

A Zoom REST API call made with a user-level OAuth token and a `userId` in its path comes back with the message "Invalid access token, does not contain scopes." The Zoom Plugin for Claude, in Anthropic's knowledge-work-plugins repository, advises swapping the `userId` for the keyword `me`, giving a path such as `GET /v2/users/me`. The error carries the code 4700.